A DevOps engineer exported `GITHUB_TOKEN` in his shell profile and assumed his private Claude Code plugin marketplace would now refresh on its own. Auto-update is on, the token is valid, and the plugins are still weeks old.

An environment token alone isn't enough. Setting `GITHUB_TOKEN`, or another provider's token, does not by itself authenticate the check that Claude Code's background auto-update makes for new commits. That check goes through the user's configured git credential helpers, the tools git asks for logins, and a token takes effect only through one of them. The `gh` CLI's helper is an example: it reads `GH_TOKEN` and `GITHUB_TOKEN`. He needs such a helper in place. For GitHub, running `gh auth login` and then `gh auth setup-git` stores a credential that the background check can use without prompting.